**My friend on Max says her Claude side panel in Chrome is a Cowork session now. At work we're on Enterprise and mine still looks like the old one. Did I install something wrong?**

Probably not. Whether the Claude in Chrome side panel runs as a Claude Cowork session depends on your plan. Max, Ultra, and Team plans get the Cowork side panel, and Pro plans get it as the rollout reaches each user.

Enterprise works differently: an owner or admin has to enable two things for the organization, Claude in Chrome and Cowork in the cloud. Both are required. Until that happens, Enterprise users see the classic side panel, which is the previous experience. If that's what you see, contact your admin and ask them to turn on both.